**I'm building my first Claude Code mod. I'd like it to pop up a native notification, and I want a whole list row to be clickable. Are either of those possible?**

Both became possible in Claude Code 2.1.295 (October 8, 2026). For the alert, a mod can call `$.ui.notify`, which raises a native notification through the user's own notification setting and says which channel sent it. For the row, the release let a mod's `Button` take children, specifically strings and `Text`. That means one list row can be a single pressable element with a chip or a dim detail placed inside it.